**Structured outputs: a schema in, a conforming response out**

Structured outputs works from a JSON schema that the developer gives to Claude Platform. The feature makes Claude's response follow that schema. It suits cases where a program will read the response and expects a fixed, machine-readable shape, such as a set of named fields that application code looks up.